Last year's fundraising presentation is still mostly right, but a nonprofit's development officer needs to update it. Two slides are wordy, a new program needs its own slide, the order no longer matches her talk, and the pages lack pictures. Starting over would waste the parts that work.

Beautiful.ai MCP, a presentation connector in the Claude marketplace, isn't limited to new decks. It can keep working on a deck that it generated or on any deck the user already has. From the chat, she can have it rewrite the wordy slides, add one for the new program, redesign others and restructure the deck. For pictures, the connector draws on three places: stock photos, web search or the user's Team Assets.